Marta is designing an MCP (Model Context Protocol) server for an architecture studio. She needs one way to get the full catalogue of project files and another to get whichever single file a user names. Writing a separate address for each of several hundred files seems absurd.

MCP resources, which expose data to clients, come in two types that cover both needs. A direct resource has a static URI that never changes, like `docs://documents`, and suits static data. A templated resource has a URI containing parameters, like `docs://documents/{doc_id}`, and suits parameterized queries.

Marta uses a direct resource at `docs://documents` for the catalogue. For individual files she defines a single templated resource at `docs://documents/{doc_id}`, where the `{doc_id}` part varies according to the file requested.